Brewers using a batch-troubleshooting app want three things from its agent: current hop prices from the internet, quicker answers, and sessions created with `async_tools`. The developer's self-hosted Claude Managed Agents server has `inference.provider` set to `bedrock`, and each request has a different answer there.

Online lookups need another route. `bedrock` supports neither `web_search` nor `web_fetch`, and agents that list them run without them and see no error. A custom tool or an MCP server can provide the web access.

Quicker answers mean fast mode, which is off by default on `bedrock`. If the provider serves a model in fast mode, set `fast_supported` to `true` in that model's entry, then set the agent's `speed` to `"fast"`.

Async tools do work with `bedrock`. AWS GovCloud is the exception: leave `async_tools` out when creating a session there.